**Q: I assumed that putting `cache_control` on one message block caches only that block. Are my tool definitions and system prompt left out?**

They are included. Prompt caching on the Claude API covers a full prefix, and the block carrying `cache_control` marks where that prefix ends. The prefix is made of three request parts, in this order:

1. `tools`
2. `system`
3. `messages`

Caching extends up to and including the designated block. So a marker on a block in `messages` covers your tool definitions, your system prompt, the message content before that block, and the block itself. Content positioned after the marked block falls outside that cached prefix.